**Who is allowed to label a Cowork cloud session, and where does the label come back?**

*A colleague put something like "CC-4410" on a session. Which Compliance API call returns it?*

That label is a tag. A user can tag a remote session (one that runs in the cloud) when they own it and it isn't in a project. Only eligible Claude Enterprise organizations have tags.

Either remote session endpoint returns them: the list, `GET /v1/compliance/apps/sessions/remote`, and the transcript, `GET /v1/compliance/apps/sessions/remote/{session_id}/messages`. Look for the `tags` object, which uses the same format as the `tags` object on a chat:

```json
"tags": {
  "cost_code": "CC-4410"
}
```

Both calls need a Compliance Access Key with the `read:compliance_user_data` scope.